**Disable (Workspace) for the Claude Code VS Code extension**

**Disable (Workspace)** turns the Claude Code VS Code extension off for the current workspace. To find it, open VS Code's Extensions view, select **Claude Code**, and open the dropdown on the **Disable** button. It is a variant of **Disable**, the action that turns the extension off while keeping it installed. Removing the extension is a different action, **Uninstall**, in the same view.